# Review notes: shutdown runbook for a nightly agent

A team submitted this runbook for a Claude Managed Agents (beta) agent that a scheduled deployment starts every night on Claude Models on Google Cloud (Anthropic managed).

```text
Emergency stop
1. Revoke the workload's Google Cloud access.
2. Delete the session.
```

**Comment on step 1.** Google Cloud IAM is the access control on this platform, so the instinct is understandable. It is not a stop switch, though. A session in progress survives the revocation, and so does the deployment's schedule.

**Comment on step 2.** The session is still running at this point, and a running session cannot be deleted or archived. Deleting would also discard the history permanently.

**Missing items.** Nothing handles the schedule, exposed keys, or workflow runs, which an interrupt does not end.

**Suggested replacement:**

```text
Emergency stop
1. Send user.interrupt by itself.
2. Pause the deployment (archive it to end the schedule permanently).
3. Rotate any key that might be exposed, at the service that issued it.
4. If workflow runs are open, send a user.message asking the agent to stop them.
5. Wait for the session to go idle.
6. Archive the session; delete it when the history is no longer needed.
```

**Notes on the new version.** Step 2 blocks new scheduled runs only: a paused deployment still allows manual runs, and step 1 remains necessary because sessions already running continue. Step 5 depends on step 4, since a workflow run can keep the session `running` after `user.interrupt`.